Claude Code once edited a file in a sibling project while Joanna was fixing a game build, and she now repeats "stay in this folder" in every request. She wants something firmer.

The `permissions.blockWritesOutsideWorkingDirectories` setting requires Claude Code v2.1.314 or later. While it is on, Claude Code refuses `Write`, `Edit`, and `NotebookEdit` calls outside the working directories, apart from some of its own files. Choosing another permission mode, even `bypassPermissions`, doesn't get those writes auto-approved.

The key has a gap that Joanna should plan for. It doesn't limit shell commands, MCP tools, or the programs that hooks run, so it wouldn't stop a shell command such as `cp` from writing to the sibling project. To limit where shell commands write, she uses Claude Code's sandboxing alongside the setting.